**Two ways to build an eval from real work: Rogo and Walleye Capital compared**

Anthropic's article "How to evaluate new models" recommends that a team build its eval, its own test of a model, from real-world tasks and grade it against the standard its people are expected to meet. Rogo and Walleye Capital both follow this approach, creating tasks, reference answers, and rubrics together with domain experts who actually do the work.

| | Rogo | Walleye Capital |
|---|---|---|
| Organization | Operator of an AI platform for investment banks, private equity firms, and other financial firms | Hedge fund |
| Tasks | BigFinance Bench: 928 open-ended research tasks written by finance professionals | The same kind of tasks its researchers work on |
| Coverage | Valuation, comparables, M&A, earnings quality, screening | From routine data analysis to alpha modeling and portfolio optimization |
| Working conditions | Open-book with tools, like someone in finance | A real checkout of Walleye's code, with access to real market data |

Rogo's stated aim is to hold a model to the same bar as analysts. Walleye's emphasis is on testing in the environment its researchers use. Frank Corrao, Head of Central Equity Quant Research Engineering at Walleye Capital, said that public benchmarks can't tell the firm much "because they don't run against our data, our code, or our conventions."

Walleye puts its results to two uses. They show the team where in the workflow a model can be relied on and where a person still needs to be more closely involved. They also help the firm decide how to improve the instructions, tools, and harness that surround the model.